## Side by side: turning SIGTERM into cancellation in three SDKs

`EnvironmentWorker`, the SDK class that executes tools and syncs memory stores for self-hosted Claude Managed Agents sessions, registers no signal handlers. The application has to connect SIGTERM and SIGINT to its language's cancellation mechanism.

**Python** cancels the task running `run()` or `handle_item()`:

```python
task = asyncio.create_task(EnvironmentWorker(client, workdir="/workspace").handle_item())
loop = asyncio.get_running_loop()
for signum in (signal.SIGINT, signal.SIGTERM):
    loop.add_signal_handler(signum, task.cancel)
with contextlib.suppress(asyncio.CancelledError):
    await task
```

**TypeScript** aborts the `signal` given to the worker:

```typescript
process.once("SIGTERM", () => controller.abort());
process.once("SIGINT", () => controller.abort());
await new EnvironmentWorker({ client, workdir: "/workspace", signal: controller.signal }).handleItem();
```

**Go** cancels the context: obtain one from `signal.NotifyContext(ctx, os.Interrupt, syscall.SIGTERM)` and hand it to `HandleItem(ctx, environments.HandleItemOptions{})`.

The wiring decides which cleanup the agent's memory files get. A session that finishes normally receives a final sync, up to 30 s of flushing for pending uploads, and removal of the store directories. Cancellation mid-session drops the final sync only: changed files are still uploaded and the directories still disappear. A kill runs none of it.

Whatever stops the worker should therefore send SIGTERM and wait 30 s or more before forcing the process down. When a hard kill does happen, edits that had not synced are lost, and the store's directory stays behind under `/mnt/memory/`. Delete that leftover before the next session attaching the same store arrives on the host.

These three SDKs are the only ones that mount memory stores on self-hosted environments. The `ant` CLI worker does not mount them either.